**How to confirm that a transparency log checkpoint belongs to your organization**

A checkpoint from the Access Transparency transparency log (beta, Compliance API) raises two questions: who issued it, and whose log it describes. These steps answer both.

1. **Build the expected origin.** Take your organization UUID from the Claude Console's Organization page and form `axt.anthropic.com/<organization UUID>`.

2. **Split the note.** The checkpoint is a `text/plain` C2SP signed note. Above the blank line are the origin, the decimal tree size and the base64 root hash. Below it, each signing key has a line that opens with an em dash (U+2014), gives the origin and finishes with base64. Unrecognized lines after the root hash can be ignored, though they remain part of what is signed.

3. **Filter the signature lines.** Pass over any line that names another origin or uses a key hash you do not hold.

4. **Match a key.** Entries in `log_keys`, from `GET /v1/compliance/transparency_log/keys`, have `verifier_key`, `key_hash` (8 lowercase hex digits), `fingerprint` (64 lowercase hex digits), `algorithm` and `public_key`. The fingerprint is the SHA-256 of the DER `SubjectPublicKeyInfo`, which `public_key` holds in base64. Skip entries with an unsupported algorithm.

5. **Check the full fingerprint, then the signature.** The `key_hash` is just the fingerprint's first 4 bytes and serves to select a key, not to identify it. A valid signature by a key in Anthropic's published key fingerprints establishes that Anthropic's transparency log service issued the checkpoint.

6. **Compare the origin line with step 1.** This comparison binds the checkpoint to your organization. A matching `key_hash` does not, because it depends on the key bytes alone. Unlike the name-dependent key ID that the base signed-note format defines for Ed25519 keys, it is identical for every origin.